**Q: We haven't hooked Claude for Manufacturing up to our ERP or CAD system yet. I assume that rules out the trade-study-report skill until IT gets to it?**

It doesn't rule it out. The trade-study-report skill requires no connector and no CAD backend, and it can run entirely from a filled-in matrix and figures you paste in. Other sources are used when they are available. The skill can read the trade study matrix and analysis results from Microsoft 365 documents. It can read a variant manifest from the plugin's `design-space-explore` skill when one exists. For cost, it can pull from the ERP, either Oracle NetSuite or Infor M3, when that is connected.